**A conversation about stopping a schedule while an upstream feed is broken (Claude Managed Agents, beta)**

Two engineers own a scheduled deployment, the Managed Agents resource that starts an agent session at each occurrence of a cron schedule. Theirs fires hourly to summarize a supplier's price feed, and the feed has begun returning garbage.

**Priya:** I want the hourly sessions to stop until the supplier fixes it. Do I archive the deployment?

**Tomas:** Not if we want it back. `POST /v1/deployments/{deployment_id}/archive` does stop the schedule, but it is terminal, and the deployment is immutable from then on. Send `POST /v1/deployments/{deployment_id}/pause`. That one can be reversed.

**Priya:** How do we check the feed with the real agent while it's paused?

**Tomas:** PauseDeployment suppresses only the scheduled triggers. Manual runs remain allowed, so RunDeployment works on a paused deployment:

```
POST /v1/deployments/{deployment_id}/run
anthropic-version: 2026-10-21
anthropic-beta: managed-agents-2026-04-01
x-api-key: <key>
```

It fires at once, whatever the cron schedule says, and the run has `trigger_context.type: "manual"`, so we can tell our tests from the hourly firings.

**Priya:** Suppose the outage lasts six hours. When we resume, do six sessions start together?

**Tomas:** No. UnpauseDeployment, `POST /v1/deployments/{deployment_id}/unpause`, resumes from the next occurrence, and nothing is backfilled. If we unpause at 14:20 on a schedule that fires on the hour, the next scheduled firing is 15:00.

**Priya:** And if we need a summary before 15:00?

**Tomas:** We call `/run` ourselves.